**Getting the 1M window through an application inference profile**

Suppose your team sends Claude Code traffic on Amazon Bedrock through its own application inference profile, identified by an ARN, and wants the 1M token context window that models such as Sonnet 5 and Opus 4.7 have by default. The condition for the ARN is a mapping from the profile's model to that ARN. You supply that mapping as an entry in the `modelOverrides` setting, and the ARN then runs with the 1M window.